`POST /v2/enqueue` is the PagerDuty Events API v2 endpoint that triggers, acknowledges or resolves an alert. It lives under the base URL `https://events.pagerduty.com`. The endpoint reference of the `pagerduty-api` skill in Anthropic's claude-tag-plugins repository says it returns HTTP status `202` along with a body of this form:

```json
{"status":"success","message":"Event processed","dedup_key":"..."}
```